**Two ways a command line can name a file**

While reviewing an upload script for a ski resort's trail-report tool, a developer notices that one line passes `./trail-map.pdf` with no symbol in front, although other lines write paths as `"@./something"`. She wonders whether the bare path is a typo.

It is correct. Anthropic's `ant` CLI has flags that natively take a file path, such as `--file` on `ant files upload`. These accept the path as it is, without `@`:

```sh
ant files upload --file ./trail-map.pdf
```

The `@` prefix serves a separate purpose. In a stdin body or a structured flag value, a string normally stands for itself, so the leading `@` tells `ant` to substitute the named file's contents. A flag like `--file` already expects a path and needs no such marker.